**Q: I moved our collector to a new hostname, updated `endpoint_url` in Terraform, and now `header_names` on the Anthropic telemetry destination is empty. What happened?**

The API removed the headers. On the Anthropic Terraform provider's `anthropic_beta_telemetry_destination` resource, a change to the scheme, host or port of `endpoint_url` needs one of two accompanying steps: change `headers_wo_version` in the same apply, or replace the resource with `terraform apply -replace`.

When neither step is taken, the API removes all headers from the destination and `header_names`, the read-only list of registered header names, reads back empty. The provider then does not send the headers again until `headers_wo_version` changes. To recover, change that number and apply, and the provider sends the headers configured in the write-only `headers_wo` map.